Rosa maintains a small data pipeline and has just started using Claude Code. A teammate's notes tell her to export a variable to pick a model, while a blog post she saved types a slash command for the same purpose. She wonders which of them is wrong.

Neither is. Claude Code reads environment variables that govern things like which model it uses, how it authenticates, where requests are routed and which features are switched on. Many of those behaviors have other controls as well: a field in a settings file, a flag on the `claude` command line, or a command typed during a session.

For the model, Rosa could set the `ANTHROPIC_MODEL` variable, fill in the `model` setting, pass `--model` at launch, or type `/model` while working. When she uses more than one control at once, the winner depends on the feature.